Building a workflow that routes customer support tickets with Claude, and then evaluating it, can both begin in one location. A developer with a sample set of historical support tickets for testing can go to https://platform.claude.com/dashboard to start on the build and on the evaluation. That address leads to the Claude Console.